**Troubleshooting: the upgraded server refuses to start (self-hosted Claude Managed Agents, database strings)**

The new server starts only when its database connection strings follow a set of rules, and these rules apply whichever release you upgraded from. Go through every string in your database settings and compare it with the causes below.

**No host is named.** Put the host in the string itself, in its PostgreSQL service file, or in `PGHOST`.

**The port count doesn't fit.** Give a single port, or exactly one port for each host. Two ports for three hosts breaks the rule.

**The URL contradicts itself.** The query, which is the part after the `?`, must not give a different user, password, host, port, or database from the rest of the URL. Keep the query's value and delete the other one.

**The username contains `:`.** That character isn't allowed within it.

**The password is in the wrong place.** Three places are valid: after the username in a URL, in the `password` key, or in `PGPASSWORD`. The text `password=` must not appear inside another value.

**The password is unquoted.** In a `key=value` string, a password needs single quotes when another key follows `password` or `sslpassword`. Any quote or backslash in it takes a backslash in front. For the password `o'neil\9`, the fragment reads:

```text
password='o\'neil\\9' sslmode=<your mode>
```

**TLS is set with `ssl`.** Replace it with the `sslmode` parameter.

**Channel binding doesn't match the login.** Delete `channel_binding=require` when the login uses a token or any method other than a SCRAM password.